**Briefing: Why Otter Moved to Claude**

*Subject:* Otter, maker of an AI Meeting Assistant, and its change of large language model provider, as reported in Anthropic's Claude Platform case study.

*Decision.* Otter left another large language model provider for Claude after a careful evaluation of performance, cost and security. The case study names neither the earlier provider nor the Claude model version adopted.

*Performance.* A context window is the amount of text a model can take in at once. The case study reports that Claude's 200K context window dramatically improved Otter's handling of long meeting transcripts. Richard Tasker, Otter's Director of Product Management, said that in tests with other models the team "had to make compromises in our solution." The larger window eliminated those constraints.

*Security.* Otter required zero data retention with Anthropic. In Tasker's words: "The Anthropic team was really accommodating in working with us. One of our requirements was zero data retention with Anthropic, which they agreed to—that was key for us."

*Cost.* Enterprise-wide deployment became feasible, the case study says, because technical capabilities came together with competitive pricing.

*Execution.* Changing platforms brought logistical work, yet Otter finished the integration without delaying its launch.

*Ongoing use.* Otter relies on Claude for many new features. The stated reasons are that Claude allows quick experimentation and offers an easy way to learn from customers whether a feature may be useful.